**We have services in Java, PHP and C#. What do the SDKs call the retired key, retired bucket and expiry fields in EFS data controls?**

The names depend on the SDK language. These fields come back when you retrieve a project's data controls with the beta data controls API for Enterprise Frontier Safeguards (EFS, in beta) on Google Cloud's Agent Platform:

| Field | Java, PHP | C#, Go |
|---|---|---|
| `retired_keys` | `retiredKeys` | `RetiredKeys` |
| `retired_buckets` | `retiredBuckets` | `RetiredBuckets` |
| `expires_at` | `expiresAt` | `ExpiresAt` |

Your Java and PHP services share one spelling, while C# capitalizes the first letter, as Go does. The meaning is identical everywhere: a key or bucket is listed as retired only after EFS stops using it for new data, and you keep it until the expiry time shown.